**One of our repos uses Gradle and another uses Maven. Is the Claude Java library published under different names for each?**

No, both build tools use the same coordinates for the Anthropic Java SDK: group `com.anthropic`, artifact `anthropic-java`, version `3.27.0`. Only the syntax differs. The Gradle repo needs a single line:

```kotlin
implementation("com.anthropic:anthropic-java:3.27.0")
```

The Maven repo spells the three parts out in a `<dependency>` element:

```xml
<dependency>
    <groupId>com.anthropic</groupId>
    <artifactId>anthropic-java</artifactId>
    <version>3.27.0</version>
</dependency>
```

Either declaration brings in the library that provides `AnthropicOkHttpClient`, the class you use to create a client for the Claude API. Both projects need Java 8 or later. Cloud platform integrations and the client-side MCP helpers aren't part of this artifact; they ship as separate add-ons.